**If I think out loud during a voice call in Claude Duet for Mac, nothing happens until I click Send, correct?**

Don't count on that. During a voice call, Claude may act on requests it hears without waiting for you to click "Send," and the call keeps listening while you use other apps, for up to an hour.

There is an exception. On Enterprise plans, where Claude Duet for Mac is in private beta, and in some organizations, requests that Claude hears while you're in other apps wait for "Send." That exception is specific to requests heard while you're in another app.